**Q: One of the channels I'd like covered is private. Am I right that the daily-brief Slack app can't read private channels as shipped?**

Yes, that is right. The Slack app for the daily-brief Managed Agents quickstart (anthropics/claude-quickstarts) is defined in `slack/manifest.yaml`, and it has exactly two scopes, the permissions Slack grants to an app: `channels:history` and `chat:write`. To read private channels, add the `groups:history` scope to that manifest. The quickstart's README advises reading its security notes before you do so. Those notes explain that the agent reads text other people wrote, that such text can try to steer it, and that the bot can post to any channel it has joined.